Her company tags documents with Microsoft Purview sensitivity labels, and a security engineer wants to notice when staff add tagged documents to Claude. The Compliance API activity feed (`GET /v1/compliance/activities`) has `claude_file_text_extracted` for this. It records that text was extracted from a file a user added and that the file had a Microsoft Purview sensitivity label.

The labels are reported in `purview_sensitivity_labels`, which takes one of four shapes: Found (`type` "found"), NotApplicable ("not_applicable"), Unreadable ("unreadable") or NotChecked ("not_checked"). She won't find a file reference on the activity: the original file is not kept, so the record names no file. A file that is also uploaded has a separate upload record. The label values come from unsigned text inside the file, so they suit alerts, not proof of classification.